Before launching an accessibility audit of a city transit website, an engineer lists her requirements: double-check each page, survive failures, stamp findings with today's date and stop within a few hours. She expects to write orchestration code for each one.

With dynamic workflows in Claude Managed Agents (beta), the agent writes the workflow itself, working from what its system prompt says. Requirements about how a run (one multi-agent execution of that workflow) behaves therefore go into the prompt as plain sentences worded for the domain:

```text
In a run, use one agent per page. Then have a second agent review every page.
One agent failing must not fail the run. List a page whose agent failed as not covered.
Take the current time inside the workflow and give the date and time to every agent.
Give the run a three-hour time limit.
```

Only the lines a job calls for belong there. To improve on a run that already happened, she should read its workflow before changing anything.